**Q: I'm running several agents on one project. Can a Claude Code plugin keep track of which agent has which task?**

Yes. The plugin-settings skill in the plugin-dev plugin (repository anthropics/claude-plugins-official) calls this pattern "Agent State Management". A per-project settings file holds agent-specific state and configuration in its YAML frontmatter, the block of fields between the `---` lines. The markdown body below it carries the task assignment and success criteria. The skill's sample file is `.claude/multi-agent-swarm.local.md`:

```markdown
---
agent_name: auth-agent
task_number: 3.5
pr_number: 1234
coordinator_session: team-leader
enabled: true
dependencies: ["Task 3.4"]
---

# Task Assignment

Implement JWT authentication for the API.

**Success Criteria:**
- Authentication endpoints created
- Tests passing
- PR created and CI green
```

Hooks then read these fields to coordinate the agents.